**Browsing add-in storage in File Explorer**

A Windows admin who wants to look at Claude Office add-in data directly needs only File Explorer. The target is a folder whose name reflects the add-in's web origin (its scheme, host and port), such as `https_pivot.claude.ai_0.indexeddb.leveldb`. Origin folders of that kind sit in `<account>\2\[n]\EBWebView\Default\IndexedDB\`, where `<account>` stands for the signed-in Office account. The claude-for-msft-365-install plugin's export-data guide says to begin by pasting in the parent location:

```
%LOCALAPPDATA%\Microsoft\Office\16.0\Wef\webview2
```